Instructions for Claude in Claude Code come in two shapes. Context and conventions that Claude should have in every session belong in `CLAUDE.md`. Guidance about a single topic, which you may want to restrict to certain file paths, belongs in a Markdown file under `rules/`, where path gating is optional. You can keep either kind in a project, committing it so that it is shared, or globally in `~/.claude/` so that it applies across all your projects.